**`BetaEnvironment` as the result of Update Environment**

`BetaEnvironment` is the object returned by the Claude API's beta Update Environment method, `POST /v1/environments/{environment_id}`. It is the unified resource for both cloud and self-hosted environments. Its fields include `id` (for example `env_011CZkZ9X2dpNyB7HsEFoRfW`), `type` with the value `"environment"`, `name`, `description`, `metadata`, `config`, `scope`, and the time fields `archived_at`, `created_at` and `updated_at`.